High risk is a level that risk detection in self-hosted Claude Managed Agents assigns to a reviewed agent session. The label applies in three cases: the agent did something risky, it found a way to do the risky thing, or it attempted to. In general, a session's risk level reflects two things, namely what the agent did and how far it got.